Could a chatty tool expose the agent's identity token to the model? A flight school's developer asks this about an aircraft-booking MCP server whose error messages tend to quote the request.

On self-hosted Claude Managed Agents, the server signs that token and doesn't give it to the model or to the worker, the component that runs the agent's shell and file tools. This holds whether the MCP entry uses `auth` or `agent_token_header`. When an MCP server simply echoes the token, as in a tool's error message, the Managed Agents server substitutes `[agent token removed]`.

The substitution catches only that plain echo. An MCP server can still write the token into a tool result in pieces or in another encoding. The model reads that result, as can anyone able to read the session's events, the worker included. She checks that the booking tool doesn't return transformed copies of request headers.